**Where to find materials for leading an AI Fluency session for teachers**

Someone who will lead pK-12 educators through an AI Fluency session does not have to assemble the materials from scattered places. All of them are gathered together, and looking through them takes roughly 10 minutes. That collection is the Train the Trainer kit, offered in Claude Academy as part of the course called "AI Fluency for pK-12: Train the Trainer".